**Blocking a tool call without ending the session**

Saying no to one tool call leaves a Claude Managed Agents (beta) session able to go on. Suppose the agent tries to open an issue in the wrong project and the call is held for approval. You refuse it, nothing executes, and the agent reads a tool result reporting the rejection along with your words: "Do not create issues in the production project. Use the staging project." Work resumes after all blocking calls are resolved. Those words travel in `deny_message`, on a `user.tool_confirmation` event with `result` set to `"deny"`.